A wedding-planning assistant on Claude Fable 5.1 keeps losing its earlier reasoning, and the developer's dashboard lumps every case under "tool problem". She wants to split that bucket into causes she can act on.

The Claude API already makes the split. Preserved thinking includes a prefix check, which tests whether the conversation before a replayed `thinking` block is unchanged. A tool-related failure is a `prefix_binding_mismatch` with one of two patterns:

- `tool_schema_changed`: an existing tool's description or `input_schema` was edited, for example a reworded venue-search tool.
- `tool_set_changed`: a plain tool was added or removed, for example a seating-chart tool that appears halfway through.

The effect is the same for both: thinking blocks produced before the change become invalid. Reordered tools belong in neither group, because order does not break the check. The fix is frozen tool text, with tools added or withdrawn by reference.